**Before I add Ads by Markifact to Claude, what exactly comes in the package, and what does it connect to?**

Three items are included in the Ads by Markifact plugin. The first is a connection called Markifact, which connects to api.markifact.com. The other two are components with the names `ads` and `getting-started`. The `ads` component is for running paid ads across platforms through Markifact, while `getting-started` explains how to use the plugin. The address api.markifact.com is the one shown for the Markifact connection on the plugin's page in the Claude marketplace.